**Q: We're still setting up Claude for Government and haven't connected SSO. The person who should co-administer the tenant has no account, so the search can't find him. Are we stuck?**

No. Until single sign-on is connected, a Claude for Government tenant administrator can add someone who doesn't have an account yet. On the Admins page of the tenant admin portal:

1. Find **Not in the search? Add by email address**.
2. Enter his address, which must be at a verified domain.
3. Click **Add tenant admin**.
4. Ask him to request an emailed sign-in link.

Two conditions apply to this route: the address has to be at one of your verified domains, and the option is available only until single sign-on is connected.